**Why the input count drops after enabling caching**

A logged input count can fall sharply after `cache_control` is added to a Claude Messages API request, even though the request sends the same content. The cached prefix is simply no longer included in that number. To recover the real size of the request's input, add the two cache counts back:

```
cache_read_input_tokens + cache_creation_input_tokens + input_tokens
```

Under prompt caching, the field that excludes the cached prefix is `input_tokens`, so it shouldn't be treated as the total.